**Keeping the channel quiet and the report current in the On-Call Kit**

An incident channel should hear only about events, while a report page absorbs everything else. The On-Call Kit (anthropics/oncall-kit) gets there by splitting Claude's instructions in two. Claude is told to refresh the report, kept as a canvas or as a file in the repo, at each full cycle regardless of what happened. It is told to message the channel only if a gate in the weather skill fires. This split is written into the weather report routine, the sixth in `templates/routines.md`.